## How to prepare an MCP host for issuer validation

This procedure is for developers of a host application that handles the OAuth redirect and passes the result to a Model Context Protocol (MCP) SDK. It follows SEP-2468 (created 2026-03-25, status Final), which introduced client validation of `iss`, the issuer parameter naming the authorization server behind a response. Confirm details against the current MCP specification, since the SEP does not reflect later changes.

1. **Expect one new parameter.** On the wire `iss` is purely an addition, so the fields your callback already reads stay as they are.

2. **Inspect each authorization server's metadata.** Look for `authorization_response_iss_parameter_supported: true`. Servers with that setting are the ones where your host's behavior matters.

3. **Extract `iss` together with `code`.** Take both from the redirect URI and pass both to the SDK. A host that talks to a server advertising support, yet does not pass `iss` along, will have those authorization flows rejected until it makes this change.

4. **Do not treat a successful build as proof of readiness.** SDKs are expected to extend their callback signatures additively, for instance through an optional `iss` argument, precisely so that existing call sites go on compiling. Your old call can therefore build cleanly and still be rejected when the flow runs.

5. **Watch for issuer misconfigurations after upgrading.** The accompanying metadata-validation requirement repeats a MUST already present in RFC 8414 Section 3.3. If your client was not enforcing it before, the upgrade may bring a previously hidden issuer misconfiguration to light.